To find each event's place in Anthropic's tamper-evident log, a developer at a tailoring-appointments startup planned to count events as they arrived and number them herself.

The Compliance API supplies that number. On `GET /v1/compliance/activities`, events of type `anthropic_access` and `cmek_preserve` carry the integer `transparency_log_leaf_index` whenever the event has a leaf, meaning an entry in the Access Transparency transparency log (beta). No other activity type ever carries it, so her code should look for it on those two types only.

The index is assigned at the moment the event is appended to the log. It is not one of the fields that make up the leaf, so if she later rebuilds a leaf's bytes from the served event, she leaves `transparency_log_leaf_index` out.